**Turn off the cost warning messages in Claude Code: how?**

Set the environment variable `DISABLE_COST_WARNINGS` to `1`, and Claude Code disables its cost warning messages. For a single terminal session on macOS, Linux or WSL, run `export DISABLE_COST_WARNINGS=1` before `claude`; in Windows CMD, use `set DISABLE_COST_WARNINGS=1`. To have it apply every time `claude` runs, add it under the `env` key in `~/.claude/settings.json`, creating the file if it doesn't exist:

```json
{
  "env": {
    "DISABLE_COST_WARNINGS": "1"
  }
}
```

To bring the warnings back by deleting that entry, relaunch `claude` afterward, since a removal from the file doesn't reach a running session.